The route plan for a cross-country move was delivered twenty messages ago, and the customer of a moving-company assistant now asks only about packing boxes. To tidy up, the developer wants to trim the tool list to what seems needed at this point.

The wait tool, `wait_20261101`, has to stay. With async tools on the Messages API (Claude Opus 4.8 and newer), the route call first got a running result, a `tool_result` block with `status: "running"`, and then a late result, a further block for the same call. Both blocks are still in `messages`. Any request whose `messages` contain either kind must have an entry for the wait tool, even after every call has ended.

What matters is the conversation history, not whether work is in progress. Keep this entry on every request that sends `tools`:

```json
{ "type": "wait_20261101", "name": "wait" }
```